Reaching the layers of a Claude Design artboard by keyboard takes two steps: Tab to the artboard's title, then press Return on Mac or Enter on Windows. If the goal is to select the whole artboard instead of going into it, the key to press on the title is Space. You can tell which artboard you have reached because its name carries a position like artboard 1 of 7. Backing out uses Escape: the first press exits with the artboard still selected, and the next press removes the selection.